Marcus is writing a Ruby tool so that an assistant can check warnings for his roofing crews. Some requests arrive with "tx" in lowercase, and when the weather service fails, his draft replies with an ordinary sentence that looks like a success.

The `get_alerts` tool in the Model Context Protocol (MCP) weather tutorial, built on the Ruby MCP SDK, handles both cases. It upcases the state code, requests the National Weather Service's active-alerts endpoint, and returns an error unless the response is a Hash with a `features` key:

```ruby
NWS_API_BASE = "https://api.weather.gov"

def error_response(text)
  MCP::Tool::Response.new([{ type: "text", text: text }], error: true)
end

state_code = state.upcase
data = make_nws_request("#{NWS_API_BASE}/alerts/active/area/#{state_code}")
return error_response("Unable to fetch alerts for #{state_code}.") unless data.is_a?(Hash) && data["features"]
```

Here `make_nws_request` is the tutorial's helper, which returns parsed JSON, or `nil` on failure. The client receives a tool result marked as an error. That form is needed because the tool declares an output schema and only error results are exempt from it.